At home, on her personal Pro plan, Priya added a plugin and Claude asked her to sign in to the outside service right away. At the agency where she manages campaigns, on a Team plan, she couldn't add the same plugin's link to that service at all.

The difference comes from how plans handle bundled connectors, which are the MCP connectors a Claude plugin includes for reaching external tools and data. On Free, Pro, Max, and Ultra plans, Claude may connect the connector when a person adds the plugin, or ask them to sign in to it. On Team and Enterprise plans, an Owner adds a plugin's connectors for the whole organization. Priya's fix at work takes two steps: she asks an Owner to add the connector, and then she connects it with her own account.